Having confirmed that earlier reasoning gets dropped, the maintainer of an astronomy Q&A bot on Claude Fable 5.2 looks through the API response for a file name or line number to fix. None is there. The Claude API's preserved-thinking check reports a mismatch through `input_transformations`, a diagnosis header or a 400 message, and none of the three names the code that edited the history.

Tracing the break takes three tools, each answering one question:

1. Where in the request? The `pattern` and `changed_validated` fields of the `anthropic-thinking-prefix-mismatch` header give the shape of the edit and the first changed path.
2. What changed there? A diff of two consecutive requests, made with `prefix_diff.py`, shows it.
3. Who wrote it? A scan of the code finds the writer.

The header is unpublished and may change or stop without notice. Its absence means no diagnosis, not no break.